**What Claude Duet for Mac takes from Claude Desktop's configuration profile**

Claude Desktop's configuration profile is only partly honored by Claude Duet for Mac. Computer use (in beta; Claude operating allowed apps) and folders (Claude searching and reading added folders) follow three kinds of limits in it: computer use limits, folder limits, and organization limits. They don't follow the profile's tool policies. Claude Duet also doesn't read Claude Desktop's other keys, such as its proxy settings. Organizations get the Mac app on Team plans, and on Enterprise plans in the private beta.